# Migration notes for a team still on Claude Opus 4.7

A coding agent pinned to Claude Opus 4.7 has three later Opus versions to consider on the Claude Platform. The measurements here come from Anthropic's 478-problem subset of SWE-bench Pro, priced as a customer is billed. Scores on that subset are not comparable to the public leaderboard. Cost per solved task means spend divided by tasks solved.

**Stop 1: Claude Opus 4.8.** At shipped defaults, one run each, it solved the same share of tasks as Opus 4.7 and spent 14% less per solved task.

**Stop 2: Claude Opus 5.** At defaults, its two runs solved 12 more points of tasks than Opus 4.8, and cost per solved task rose 21%. The effort level, the per-request setting that trades cost for intelligence, changes that picture: Opus 5 at `low` beat Opus 4.8's default at roughly 30% of Opus 4.8's cost per solved task. Include `low` in any trial of Opus 5.

**Stop 3: Claude Opus 5.5.** Its token prices are lower than Opus 5's, and the largest reduction is on cache reads, the input tokens served from the prompt cache. Look up the rate for this model, since cache-read prices differ by model.

**Price cuts in other families.** Check the rate card as well as token counts at each stop. Claude Sonnet 5 consumed more tokens per task than Claude Sonnet 4.6 and still saved money, because its lower per-token price more than covered the extra. Claude Sonnet 5.5 keeps Sonnet 5's prices except for cache reads, which are halved. In the frontier tier, a lower cache-read price explains most of Claude Fable 5.1's saving.

Test each candidate on your own tasks before switching.